An environment variable credential, stored in a Claude Managed Agents vault, securely injects a secret into the agent's sandbox. Vault support for this credential type was added on June 9, 2026. It was meant for CLIs, SDKs, and other services that authenticate through environment variables. A later addition on June 30, 2026, the `injection_location` setting, controlled whether the value is substituted at egress into outbound request headers, the request body, or both.